**Q: Could I make every mount read-only in my Claude Platform MCP tunnel stack, `data/` included?**

Not for the `setup` service. In the Docker Compose install of MCP tunnels (research preview) with programmatic access, `setup` sends its output to `/data`, so its mount is writable. The `mcp-proxy` service already gets both of its mounts read-only:

```yaml
setup:
  volumes:
    - ./data:/data
mcp-proxy:
  volumes:
    - ./config/mcp-proxy.yaml:/etc/mcp-gateway/config.yaml:ro
    - ./data:/data:ro
```

Ownership on the host matters too. The containers run as the non-root UID `65532` and need write access to `data/`, so hand the directory to that user from inside `mcp-tunnel/`:

```bash
sudo chown 65532:65532 data
```